An analysis instructor is checking a solution that cites several standard theorems and also claims an infinite series is bounded by pointing to its regularized value. He wants to know where such a proof tends to break.

The math-olympiad skill (`anthropics/claude-plugins-official`) gives its verifier agent two numbered failure patterns for these steps.

Pattern #5 covers cited theorems. For each theorem invoked, the verifier re-checks the hypotheses from scratch. The skill's example is that "continuous on [0,1]" is not the same as "continuous on ℝ".

Pattern #6 covers the series. For any infinite sum said to be "bounded" via a regularized value, the verifier checks the boundary. If there is a pole there, the sum diverges, and the claimed bound does not hold.